**`BetaComputerCursorPositionResult` and other TypeScript return shapes**

`BetaComputerCursorPositionResult` is the `{ x, y }` object that `cursor_position` resolves to in a TypeScript driver for the beta computer toolset. `screenshot` resolves to a `BetaScreenshotResult`, `{ data, mediaType: "image/png" }`, where `data` is base64. `left_click` can resolve to nothing, as Claude reads "Clicked." `key` can default to one press when no count arrives. These method bodies use `display`, your own desktop wrapper:

```typescript
// screenshot
return { data: await this.display.pngBase64(), mediaType: "image/png" };

// cursor_position
const { x, y } = await this.display.cursor();
return { x, y };

// key
await this.display.press(input.text, input.repeat ?? 1);
```